Getting the Claude Gateway image into Artifact Registry, in the Cloud Run Terraform example from anthropics/claude-code, takes three commands. Running `gcloud auth configure-docker us-east5-docker.pkg.dev` sets up Docker for the registry host. Next, `docker build --platform=linux/amd64 --provenance=false -f ../Dockerfile` builds the image under the tag `us-east5-docker.pkg.dev/<project>/claude-gateway/gateway:${VERSION}`, where `${VERSION}` holds the downloaded Claude Code release's version. Finally, `docker push` with that same tag uploads it.